Writing an ID onto a Claude API batch request allows a choice of spelling; reading it back from a result does not. A developer using the Claude PHP SDK can pick snake_case `custom_id` or the form `customID` for the key in the request array, while avoiding `customId`, which leaves the request with no `custom_id`. Whichever valid key was used, the result entry from `resultsStream()` exposes the value through the property `$entry->customID`.

```php
$request = ['custom_id' => 'invoice-12', 'params' => [...]];

// Later, on the matching result entry:
echo $entry->customID;  // invoice-12
```